**Q: My tool definitions carry `cache_control` breakpoints. In a message thread, do I repeat them each turn so the markers stick? And is `"system": null` OK as a placeholder?**

No on both counts. With message threads, a Messages API beta in which the server briefly holds the conversation, `system` and `tools` belong to the create request alone, the one carrying `"thread": {"type": "create"}`. Any `cache_control` you put on them travels with them on that first request. Continue requests must omit both fields entirely, and sending either one, even as `null`, produces a 400. A continue request carries just the new messages plus this field:

```json
"thread": {"type": "continue", "previous_message_id": "<previous response id>"}
```

Every request in the thread also needs the beta header `message-threads-2026-08-12`.